**Troubleshooting `user.interrupt` in Claude Managed Agents**

*I sent an interrupt and nothing changed.* Look at the state the session was in. An interrupt against a session that is already `idle` is normally a no-op. If the session was paused at its budget (`stop_reason: budget_reached`), the event was accepted and then ignored. It was never persisted, so searching the event history for it finds nothing.

*My outcome does not show as interrupted.* With an active outcome (a rubric-graded iterate loop), an interrupt sets `span.outcome_evaluation_end.result` to `"interrupted"`. That marking does not happen at a budget pause, because the interrupt has no effect there.

*The turn says `end_turn`, so did the interrupt fail?* The value proves nothing either way. Interrupted turns and turns that finish unaided both end with `stop_reason: end_turn`. Keep your own flag for each interrupt you send.

*The agent stopped and never asked what I wanted.* An interrupt is not delivered to the agent as a message; the agent simply halts. Send a `user` event afterward with the new instruction.

*My self-hosted session is idle with no error.* On a self-hosted environment, a worker can fail the work item it claimed. A memory-store mount error is one cause. The session then sits `idle` with `stop_reason: requires_action`, and no error event appears. In this case, unlike the usual idle one, `user.interrupt` acts: it puts the work back in the queue for the next worker claim.